**If I never set an execution identity on my Managed Agent, it runs as a service account, correct?**

Correct. In the beta Claude Managed Agents API, the execution identity is the execution principal for runs of an agent, meaning the identity that those runs execute as. The parameter type, `BetaManagedAgentsExecutionIdentityParams`, offers two choices: `service_account` and `aws_role`. Of those, `service_account` is the default, so `aws_role` is the one you have to choose deliberately. Each choice has its own variant of the union type, `BetaManagedAgentsServiceAccountExecutionIdentityParams` for the first and `BetaManagedAgentsAWSRoleExecutionIdentityParams` for the second.